Two things must be in place before Claude can browse saved MCP (Model Context Protocol) servers, manage evaluation suites or launch evaluation runs on MCPJam's hosted project resources. The user needs an account with MCPJam, and the user needs access to an MCPJam project. Those are the requirements set out in the Claude marketplace listing for the MCPJam connector.